A surf report website submits its beach write-ups to Claude in bulk, sleeps for exactly one hour on a guess, and then tries to read the answers. The guess wastes time on quick jobs and doesn't allow for slow ones.

The Message Batches API runs requests asynchronously. Most batches finish within 1 hour, but one may take up to 24 hours. Checking the batch's status removes the guess. Anthropic's end-to-end Python example retrieves the batch every 10 seconds and leaves the loop when `processing_status` is `"ended"`:

```python
while True:
    batch = client.messages.batches.retrieve(batch.id)
    if batch.processing_status == "ended":
        break
    time.sleep(10)

for result in client.messages.batches.results(batch.id):
    print(result.custom_id, result.result.type)
```

The example doesn't call `client.messages.batches.results(batch.id)` until the polling loop has exited, and the surf site's script follows the same sequence.